**The Claude Code skills guide and Claude Agent SDK sessions**

The Claude Code skills guide covers authoring Agent Skills (`SKILL.md` files) in depth, and its guidance applies to Claude Agent SDK sessions too. Four sections make good starting points. The frontmatter reference lists every supported field. The section on passing arguments covers `$ARGUMENTS`, `$0`, and `$1`. The dynamic context section describes `` !`command` `` lines. The section on where skills load covers every skill location, plugin namespacing, and which skill runs when two share a name.